**Q: I found a skill called `zoom-oauth` in Anthropic's knowledge-work-plugins repo. What is it for?**

`zoom-oauth` is the reference skill for Zoom authentication in the Zoom plugin, a Claude plugin for planning, building and debugging Zoom integrations. The file is `partner-built/zoom-plugin/skills/oauth/SKILL.md` in the GitHub repository anthropics/knowledge-work-plugins. Its description says to use it after routing to an auth workflow, so it comes into play once authentication is already the task at hand. From there it covers choosing app credentials, picking a grant type, selecting scopes and working out token refresh behavior. It is also meant for debugging Zoom OAuth failures.